**Q: My team loses a lot of time patching up messy LLM responses. Is it right that Attention's engineers did less of that after moving to Claude?**

That is what they reported. In Anthropic's case study on Attention, whose AI sales platform integrated Claude Haiku, Sonnet and Opus, the engineers said they spent significantly less time writing code to clean up AI outputs and more time building new capabilities. The reasons given were Claude's steerability, meaning how well the model can be directed through instructions, and its handling of complex instructions. The case study describes this as a direct effect on Attention's own development velocity, with engineering time shifting from output cleanup to new feature development.